**How does Claude know which result answers which tool request?**

*If I send several tool outputs back through the Claude API, how are they paired up? By tool name?*

The pairing is done with IDs. Each tool use block, which is Claude's request to run a tool, carries an `id`. Every one of those blocks must be answered by a tool result block, and the result's `tool_use_id` field is set to the `id` of the request it answers. In Python, where `tool_request` is the tool use block and `tool_output` is what your tool returned:

```python
tool_result_block = {
    "type": "tool_result",
    "tool_use_id": tool_request.id,
    "content": json.dumps(tool_output),
    "is_error": False
}
```

Copy the ID from the specific request being handled, and build one result per request.